In Claude Managed Agents (beta), redacted delivery is one of two ways that an advisor's advice reaches the client. The advisor is a model that a session's primary thread consults mid-turn. An advisor model that returns redacted results through the Messages API advisor tool delivers this message content on every client surface:

```json
[{"type": "redacted"}]
```

The agent still reads the full advice server-side. The other way is plaintext delivery: a model that returns plaintext through the Messages API advisor tool delivers readable text content. The advisor model's policy determines which way applies.